Before adding an extension to his work browser, an event planner likes to check what its maker has committed to about data that comes from Google's services.

For Claude in Chrome, which is a Google Chrome extension, Anthropic makes a specific statement: the use of information received from Google APIs will adhere to the Chrome Web Store User Data Policy, including the Limited Use requirements. An API is an interface through which software exchanges information with a service. The commitment names two things he can look up, the Chrome Web Store User Data Policy as a whole and its Limited Use requirements in particular, and it covers information that the extension receives from Google APIs.